**Q: My app lets users supply a dictionary of options, and I was going to forward it straight into `extra_body` on my Claude calls. It can only add new fields, right?**

No, it can replace existing ones too. The Anthropic Python SDK offers three request options for sending extra or undocumented parameters: `extra_query`, `extra_body`, and `extra_headers`. Each `extra_` option overrides a documented parameter of the same name, so a user's dictionary could change a value that your code set. For security reasons, use these options only with trusted input data, such as values you define yourself:

```python
message = client.messages.create(
    model="claude-opus-5-6",
    max_tokens=1024,
    messages=[{"role": "user", "content": "Hello, Claude"}],
    extra_body={"my_param": True},
)
```

In this example, `my_param` stands in for the parameter you need.